# Search performance in Claude Code on WSL

The Windows Subsystem for Linux (WSL) gives a developer two file systems on one machine: the Linux file system, with paths under `/home/`, and the Windows file system, reached through paths under `/mnt/c/`. Working across these file systems carries disk read performance penalties. For Claude Code running on WSL, those penalties may show up as slow searches or as fewer matches than you expected.

Three remedies address the problem, each at a different level.

The first changes the request. A search that names a directory or a file type covers fewer files. "Search for JWT validation logic in the auth-service package" limits the work to one package, and "Find use of md5 hash in JS files" limits it to one kind of file. This remedy needs no change to your setup.

The second changes where the project is stored. If possible, keep the project on the Linux file system under `/home/` rather than on the Windows file system under `/mnt/c/`. Claude Code on WSL then reads project files from the Linux side.

The third changes where Claude Code runs. Consider running Claude Code natively on Windows instead of through WSL, which gives better file system performance.

A developer whose repository sits under `/mnt/c/` and whose searches return incomplete results could start with narrower prompts, and then weigh moving the repository to `/home/` against running Claude Code on Windows directly.